If enabling thinking on Claude Opus 5 is not an option, separate prompts for each side effect are unnecessary. The occasional tool call leaked as text and the occasional internal XML tag can be addressed together. Let the model say a brief sentence before using a tool. Give it a way out when nothing fits: "If no tool can express what the user asked for, say so instead of guessing." Then add a general rule: "Do not include internal or system XML tags in your response." These three parts form the single combined instruction for thinking-disabled integrations.